**Q: When Claude uses the QuickDesign plugin to make a talking-head ad, which video model does it pick? Can I steer it to something else?**

The QuickDesign skill, part of the quickdesign plugin in the anthropics/claude-plugins-community GitHub repository, makes Seedance 2.0 Reference-to-Video the default. Its slug is `seedance-2.0-r2v`, its category is `video_generate`, its provider is fal or kie, and its status is primary. The skill applies it to any video with a spoken script: UGC, talking avatar, promo, explainer or multi-scene ad, whether it has one segment or several. You can steer it by opting in explicitly, for example by saying "use Sora 2" or "use Kling". The only other case where the skill tells Claude to switch is when the model is no longer in the registry.